A pottery teacher who sells weekend workshops wants Claude's help organizing his students into groups and drafting emails to them. A friend suggested Customer.io, but he has never signed up. He assumes he must register somewhere else first and come back to Claude afterwards.

The listing for the Customer.io plugin in the Claude marketplace addresses people in his position directly: "New to Customer.io? Create your account while you connect." According to the listing, then, an existing account is not needed before starting, because a newcomer can create one during the connection step.

The plugin, found at claude.com/marketplace/plugins/customer-io, links Claude to Customer.io with the official MCP connector. The teacher can begin there and create his Customer.io account as he connects. The listing says users can build segments in Journeys and draft Design Studio emails, which matches his two goals.